A platform engineer named Kofi has built an automated assistant that scans open source projects for broken links and files reports by itself. He plans to point it at the Model Context Protocol (MCP) project and let it run overnight.

Before he does, there is a rule written for exactly this case. AI agents contributing to MCP must follow `AGENTS.md`, a file in the `modelcontextprotocol/modelcontextprotocol` repository that limits when agents can open issues and pull requests. It is at https://github.com/modelcontextprotocol/modelcontextprotocol/blob/main/AGENTS.md.

Although any person can open an issue without an invitation or role, Kofi's agent can do so only within those limits. He should read the file and make sure the agent follows it. A separate ground rule also applies to him as a contributor: any AI assistance has to be disclosed.